**The `org:admin` scope and federation issuer endpoints**

`org:admin` is the OAuth scope that every federation issuer endpoint in the Claude platform's beta organization API requires. A request to Create, List, Get, Update or Archive Federation Issuer must carry an OAuth access token with this scope. The rule applies to the two **GET** operations, List and Get, just as it does to the three **POST** operations. Admin API keys are not accepted on any of the five endpoints under `/v1/organizations/federation_issuers`.